The `"$defaults"` pin in the auto mode `environment` list of Claude Code's example `settings-hipaa.json` keeps the built-in sensitivity entries in place. It does not limit what auto mode's data exfiltration rule trusts. A developer's own `environment` entries are still added to the list, and the rule treats the repositories, domains, and buckets listed there as trusted. Auto mode is the Claude Code mode where a classifier reviews each action in place of a person.